**Q: Our GovCloud setup of the Claude apps gateway serves just a short list of Bedrock models, and Claude Code's default isn't among them. Does that need any extra work?**

Yes. When the `models` block in `gateway.yaml` omits either Claude Code's default model or the Haiku model it uses for background tasks, add a policy, meaning a managed settings policy in the `managed` section. Two steps are involved:

1. Set the policy's `availableModels` key to the `id` of each entry in your `models` block.
2. Have sessions start on a model that the policy allows.

Take care if the gateway has no policies yet: your first policy can turn off settings from other managed sources. If the `models` block for Amazon Bedrock in AWS GovCloud (US) already includes both models, this step isn't needed.